**Interview question: "Claude asks for three shell commands at once. Where do they run, and how do you answer?"**

This question tests a candidate's grasp of the bash tool (`bash_20250124`) in the Claude API. A strong answer covers three points.

**Where the commands run.** They run in the developer's application. The bash tool is a client tool, a kind of tool that Claude requests and the application carries out. Claude never executes a command. It names one in a `tool_use` block, and the application runs it in a persistent bash session and reports back with a tool result.

**Who keeps the shell alive.** Again the application. The API is stateless, so no trace of the shell session passes from one request to the next. The application holds a single bash process open across tool calls and decides when to start it, how long it lives and when to restart it.

**How several calls are answered.** The basic cycle handles one command: Claude sends a `tool_use` block with a `command`, the application runs it, a `tool_result` block carries the output back, and Claude then either requests another command in that session or replies with text. When one response holds three `tool_use` blocks, the application executes them in the order given, within the same session, and returns the three `tool_result` blocks in a single `user` message.

**Weak answers to listen for.** A candidate who proposes running the three commands simultaneously has missed the ordering rule. One who opens a shell per command has missed the same-session rule. One who sends three separate messages has missed that the results go back together.